**Reading your own logs: four puzzling patterns in Inference hooks traffic**

The observations below come from operating an AI security server, the endpoint that gives Anthropic allow or deny verdicts for a Claude Enterprise organization using Inference hooks.

**The handler finished in 4,900ms, yet the exchange timed out.** Handler timing misses part of the picture. The administrator's verdict timeout, 5,000ms unless set elsewhere between 1 and 10,000ms, also pays for the connection, the TLS handshake, and the transfer of request and response. Tool call frames run under the same timeout as prompts.

**We returned a 503 and no second attempt came.** None was due. Anthropic retries once, 100ms later, solely when the connection attempt fails. A server that has responded, even with an error, doesn't see that exchange again. When a retry does occur, it keeps the first attempt's `webhook-id` and signature and draws on the same timeout budget.

**Prompt frames stopped although the prompt handler was healthy.** Look at the file and tool call handlers. All three frame kinds feed one circuit breaker, which stops enforcement after sustained webhook failures attributable to the server, so errors on file frames can silence the prompt checks as well. Failed **Test connection** prompts aren't the cause, because they don't count toward the breaker.

**Traffic resumed right after we denied a test prompt.** That is correct behavior. A recovery check needs only a valid verdict, and deny qualifies just as allow does. Had the check ended in a webhook failure, the breaker would have stayed tripped with more checks to follow. If checks stop arriving altogether, ask whether an Owner changed the configuration, which ends them; an Owner can turn **Enforce verdicts** back on at any time.